**Q: Exactly which OAuth checks does Claude Code relax for MCP servers under `MCP_SDK_GENERATION=v1`?**

The issuer check and the token endpoint check. Starting Claude Code v2.1.323 or later with that variable runs the v2 Model Context Protocol (MCP) runtime in compatibility mode, where:

- An MCP OAuth sign-in proceeds even if the authorization response names an unexpected issuer, or names no issuer although the server's metadata promises one.
- Token requests may go to an `http://` token endpoint that isn't at `localhost`, `*.localhost`, `127.0.0.1`, or `::1`.

Outside compatibility mode, Claude Code fails a sign-in with an unexpected issuer and sends credentials only to HTTPS token endpoints or those local addresses. With the variable set, a sign-in can complete during an authorization server mix-up attack and credentials can cross the network unencrypted, so remove it once your servers work without it.